A design teacher remembers trying early AI tools and getting layouts that worked but looked lifeless. Preparing a lecture, he wants a practitioner's account of whether that changed.

One comes from an engineer for Figma Make, Figma's Claude-powered tool for building interactive prototypes or apps, quoted in Anthropic's case study on Figma. The engineer said: "Before Anthropic came around, you saw these AI models were intelligent, but they definitely lacked taste, they lacked character. You would ask them to generate a design and the design would come out rather flat." The engineer went on: "And then Anthropic came around and now we have both intelligent models and models with taste." The Figma team offered this as part of its view that Claude's design sensibility sets it apart. It is one engineer's judgment, and the teacher can quote it as such.